A podcast producer remembers sending his co-host a link to a Claude chat with episode ideas, but he can't find the message or recall when he sent it. He isn't even sure the share went through.

The **Shared chats** modal in Claude answers both questions for users on Free, Pro, Max, or Ultra plans. He reaches it through Settings > Privacy, where the **Privacy settings** section has a "Manage" button next to **Shared chats**. For each shared chat, the modal lists three things: the title, the date shared, and the link. If the episode chat is listed, he can see the date and get the link from there. If he has no shared chat snapshots at all, the modal displays "No shared content found" in place of a list.